Priya clones a teammate's repository and runs `claude mcp list` to check the project's tool connections. The repository commits `enableAllProjectMcpServers` in `.claude/settings.json`, so she expects every server to connect, but each one shows `⏸ Pending approval`.

Claude Code does this on purpose. Project-scoped MCP (Model Context Protocol) servers are defined in `.mcp.json`, and a cloned repository can't approve its own servers. Until the workspace is trusted, `claude mcp list` and `claude mcp get` read approvals only from settings files that aren't checked into the repository. A committed `enableAllProjectMcpServers` or `enabledMcpjsonServers` is ignored in an untrusted folder, so the server is neither connected nor health-checked.

Priya trusts the workspace by starting Claude Code in the project folder and accepting the workspace trust dialog:

```bash
claude
```

Afterward she can run `claude mcp list` again to see each server's status.